**Model retirement as a limit on prefill support**

Retirement ends all service for a Claude model on a given platform: each request to it fails, whether or not it has a prefill (a developer-written `assistant` message placed last in `messages`). The Messages API therefore takes prefills on Claude 4.5 and earlier models only while they remain unretired where you call them. On Anthropic-operated platforms, Claude Sonnet 4.5 is retired and Claude Opus 4.5 is deprecated. Partner-operated platforms keep their own retirement schedules.